**Claude Opus 5 thinking blocks inside a Claude Fable 5.1 conversation**

Claude Opus 5's `thinking` blocks carry no conversation record that Claude Fable 5.1 could compare against the current history. Editing a message ahead of one therefore does not invalidate it. The prefix check, which tests whether the conversation before a block is unchanged, can fail only on turns that Claude Fable 5.1 produces after the migration. Those later blocks are sensitive to edits in the usual way on the Claude API.